**Q: If the host turns on RTMS by hand in the Zoom client instead of my service calling the API, my webhook handler still gets the same event, correct?**

Correct. The RTMS (Real-Time Media Streams) bot example in the partner-built Zoom plugin for Claude, kept in anthropics/knowledge-work-plugins, describes two ways to start streaming. One is the REST call `POST /meetings/{meetingId}/rtms`. The other happens inside the meeting: the host clicks **Apps**, picks your RTMS app, and then clicks **Start RTMS**. According to the example, both paths fire the same `meeting.rtms_started` webhook, so one handler for that event covers a manual start and an API-triggered start alike.